# `Managed settings document could not be parsed as a JSON object; none of its settings are in effect. Fix or remove it.`

Managed settings are the settings an organization applies to Claude Code. This configuration warning means Claude Code tried to parse the managed settings document as a JSON object and failed. The failure covers the whole document, so not one of its settings applies. There are two ways out: repair the document so that it parses as a JSON object, or remove it.